**Q: If I ask Claude how my sales team did last week using the Common Room plugin, what should the report look like? And will it cover pipeline?**

The manager-report skill tells Claude to lead with one sentence a manager can act on, such as "Two of your eight reps sent nothing to sequences last week.", and then give the table. Claude is to state the window, the time zone and the teams covered, and to say what a metric counts when that matters. For trends it offers a chart, as a chart or doc artifact if the client supports one.

Pipeline is handled elsewhere. Because activity isn't an outcome, the skill hands questions about pipeline or meetings to the roi-attribution skill.